**Which models have non-beta computer use on the Claude API?**

*Calling the Claude API directly, may add Google Cloud later. Which models support desktop control outside beta?*

The same list applies on the Claude API, Claude Models on Google Cloud (Anthropic managed and Google managed), and Microsoft Foundry hosted on Anthropic. On those platforms the computer use tool, which provides screenshot, mouse, and keyboard control, is available in the Messages API for:

- Claude Fable 5.2, Claude Fable 5.1, and Claude Fable 5
- Claude Mythos 5.2, Claude Mythos 5.1, and Claude Mythos 5
- Claude Opus 5.6, Claude Opus 5.5, Claude Opus 5, and Claude Opus 4.8
- Claude Sonnet 5.6, Claude Sonnet 5.5, and Claude Sonnet 5
- Claude Haiku 5.5

Adding either Google Cloud option leaves your set of available models unchanged.